**Q: I assumed `session.end` only reaches my mod when the user is done with the session. What about when Claude Code restarts, or someone disables my plugin?**

It covers those cases as of Claude Code 2.1.333 (November 30, 2026). That release began raising `session.end` for mods in two more situations:

- When Claude Code restarts itself, as it does on `/tui`.
- When the mod's plugin is turned off or uninstalled. This case carries the new reason `unload`.

A hook on `session.end` can therefore check for the reason `unload` to recognize that its plugin was turned off or uninstalled. Don't write the hook on the assumption that the event always means the user left, since a self-restart raises it as well.